A customer success manager hears that her strongest supporter at a client has left. She wants to confirm it and learn whether his new employer is worth pursuing.

For a contact already in Common Room, the properties `jobChangeDate` and `previousCompany` show a job change, and `currentCompany` carries the new company's `domain`. The contact-research skill in the Common Room plugin goes further when the contact was a champion. It has Claude check the new company in Common Room with `commonroom_list_objects` for owner, customer status and open opportunity. If the company is not there, Claude checks Prospector through `ProspectorCompany` with `groupWebsite` `eq` the domain. Claude then rates the new company's fit against the company context, meaning what her company sells and who it sells to.